Ingrid builds an agent in Go for a video studio. Some of its tools start renders that finish much later, and she has been faking this with her own "check back soon" replies. She also wants a permission rule attached to the custom tools she defines for Claude Managed Agents.

Version 2.20.0 of the Anthropic Go SDK (anthropic-sdk-go), released on 2026-12-09, covered both needs by adding async tools and Managed Agents custom tool policies. For async tools, it added `status` on tool results, the `wait_20261101` tool and `capabilities.async_tools`. Managed Agents gained `async_tools` on sessions and on deployments, and custom tools gained `permission_policy`. Ingrid should upgrade to 2.20.0 or later, then look to `async_tools` for the session or deployment and to `permission_policy` for each custom tool.